**What is Benchling, and how does it use Claude?**

Benchling is an R&D platform for biotech. Scientists work in it every day to manage data, document experiments, run analysis and collaborate. According to Anthropic's customer case study on the company, Benchling uses Claude in Amazon Bedrock to embed AI agents directly into those scientific workflows. The purpose of the agents is to automate tedious tasks for researchers who work with complex biological data, inside the platform where that work already takes place.